`gateway.replicaCount` sometimes has to go down on an existing Helm install before a Claude Enterprise MCP tunnel can change its certificate option. This applies when three tunnel clients (pods and hosts) already run. Lower the count on one install and apply the change first, then add the second install that uses the new option. A total above three across all installs can cause one client to be refused.